A Claude API message thread, which lets later calls send only their new messages, has to be timed over whole conversations. Each continue call needs the ID of the last response, so a continue cannot be measured apart from the conversation before it. The measurement runs on an eval or in the application's own timing. Prompt caching stays on in both the threaded and the unthreaded version.